How does a Java or Go agent keep its tool loop going once the Claude API conversation becomes very long? Its SDK includes a tool runner but offers no client-side `compaction_control`, and the same gap applies to C#, PHP and Python from v1.0 onward. The answer is to let Anthropic's servers compact the context when it reaches a token threshold, which is compatible with all of these tool runners. To request it, the developer adds the `compact_20260112` edit to the `context_management` parameter of the request.